**Q: I help maintain anthropic-sdk-typescript and need to cut a release outside the automated pipeline, for just one package. How is that done?**

Manually run the `Create releases` GitHub action, whose workflow file is `create-releases.yml`, in the anthropics/anthropic-sdk-typescript repository. Give it the path of the package you want to publish. The CONTRIBUTING.md of the Anthropic SDK for TypeScript offers two example paths: `.` and `packages/vertex-sdk`. Running the action releases that package to package managers. One prerequisite applies: an organization or repository secret has to be set up. The guide also says not to publish from your own machine.